Olu's build-monitoring agent should check the test results at 4:30 this afternoon, once only, and he has been using a sleep loop to wait. The `CronCreate` tool in the TypeScript Agent SDK fits better, since it schedules a prompt to run on a 5-field cron schedule.

The required inputs are `cron`, the schedule, and `prompt`, the text to run. Times are interpreted in local time. Setting the optional `recurring` field to `false` makes the job fire a single time at the next match:

```json
{
  "cron": "30 16 * * *",
  "prompt": "Check the latest test results",
  "recurring": false
}
```

Jobs are session-scoped by default, meaning they belong to the session that created them. Surviving a restart takes `durable: true`, which isn't available in every session.